At an agricultural cooperative, outbound traffic passes through a gateway that only allows listed routes. A developer wants to send a season's worth of field reports to Claude as one bulk job, and the network administrator asks exactly which method and path to permit for submitting it.

The feature is the Message Batches API, which runs Messages API requests asynchronously at half the standard price. Its REST endpoint is `POST /v1/messages/batches`, and that is the route for submitting a job.

The developer's own code doesn't need to build that URL. The Anthropic Python SDK exposes the API as `client.messages.batches` on a standard client:

```python
import anthropic

client = anthropic.Anthropic()
batches = client.messages.batches
```

Methods such as `create`, `retrieve` and `results` are all called on `client.messages.batches`, so no separate batch client has to be constructed.